**Q: I'm on the finance side and new to all this. Does Anthropic think coding agents will make software cheaper overall, and if so, why?**

Anthropic's 2026 Agentic Coding Trends Report predicts that the total cost of ownership of software development will decrease. It ties the decrease to three things happening together. Agents augment engineer capacity, project timelines shorten, and faster time to value improves return on investment. The report describes this as a shift in the economics of software development and lists it among the predictions for Trend 6. It is a forecast by Anthropic about what agents may change in 2026.